**MCP App views and MCP tasks in claude.ai chats**

An MCP App view named in a tool's `tools/list` entry to all clients changes how claude.ai chats call that tool. Calls from the chat's main conversation omit the `io.modelcontextprotocol/tasks` extension, the client capability that lets a Model Context Protocol server answer a long-running call with a task. The server therefore has to finish the work and return the tool's output in the `tools/call` response itself.